A logistics company runs its shipment-tracking agents on its own servers. After moving to a newer release last week, the team keeps hitting a problem that nobody has managed to fix, and an engineer wants to go back to what worked before.

Self-hosted Claude Managed Agents has a procedure for this, called a rollback. It returns the deployment from the new release to the old release, meaning the one that was running before the upgrade. A rollback is meant for trouble that an upgrade caused and that you can't resolve.

The team should first check what actually went wrong. If the upgrade stopped partway and failed, troubleshooting the upgrade comes before any rollback, because it might still be possible to finish it. Here the upgrade completed and the unfixable problem appeared afterward, so going back to the old release fits.